**Telling which mode governed a tool call**

To learn which permission mode applied to an accepted or rejected tool call in Claude Code, read the mode captured at the start of that call's permission check. A session in Manual mode shows up as `"default"`, and the other values are `"plan"`, `"acceptEdits"`, `"bypassPermissions"`, `"dontAsk"`, and `"auto"`. When a subagent makes the call, the recorded mode belongs to the subagent, not to the session. From v2.1.301 onward, Claude Code exports this value as `permission_mode` on the `claude_code.tool_decision` OpenTelemetry event.